Wedding toasts are the specialty of a small Rust command-line tool with two modes: an interactive one, where the best man watches the speech appear, and a quiet one that just saves the result. Its author would rather not maintain two separate ways of getting the finished speech from Claude.

Both modes can end in the same Claude API Rust SDK call. On a stream opened with `accumulate()`, `final_message()` returns the complete message whether or not events were read first. Interactive mode awaits it after a `try_next()` loop that prints the text deltas:

```rust
let mut stream = client.messages().create_stream(params).accumulate().await?;
while let Some(event) = stream.try_next().await? {
    if let Some(text) = event.text_delta() {
        print!("{text}");
    }
}
let message = stream.final_message().await?;
```

Quiet mode needs only the complete message, so it skips the loop:

```rust
let stream = client.messages().create_stream(params).accumulate().await?;
let message = stream.final_message().await?;
```